Cataloguers at an auction house dictate lot descriptions, and Claude turns them into records. Replies sometimes omit the estimate field, the arguments for the "save lot" tool drift in shape, and the developer maintains a hand-written schema alongside a matching class in code.

Three features address the three complaints. Structured outputs, a Claude Platform feature, make Claude's response follow a JSON schema that the developer supplies, which fixes the shape of the record. Strict tool use, in the Messages API, makes Claude's tool inputs follow the tool's JSON Schema, which fixes the arguments. Typed structured output helpers in the SDKs build the JSON schema from a type in the code and parse Claude's response into that type, so the lot class is the only definition to maintain.